The single-cell-rna-qc skill, which lets Claude run quality control on single-cell RNA-seq data, is added for an organization in Claude.ai by an Organization Owner on a Team or Enterprise plan. With the ZIP downloaded and the skills and code execution switches both on in Organization settings, the owner opens the organization's skills and plugins, selects the add button at the top, and uploads the skill zip file.